Meenakshi runs sales for a textile exporter in Coimbatore. Her supplier meetings happen in whichever Indian language the other side prefers, but her director wants the written record in English, and she is tired of translating her scribbles every evening.

Vylo is built for that gap. It is a meeting-memory product listed in the Claude marketplace under the tagline "Your meeting memory". According to its listing, Vylo records the user's meetings and writes clean English notes, and it does this across 18+ Indian languages. For Meenakshi, that means she can let Vylo record a meeting and then work from the English notes it writes. The listing gives the count as "18+" without naming the languages, so she would still need to confirm that the ones her suppliers speak are covered. The marketplace page also carries an "Add to Claude" button.